Amara writes a newsletter about developer tools and is drafting a timeline of how JetBrains adopted AI agents. She needs to know which agent came first and what came after it. According to Anthropic's case study on JetBrains, the company launched Junie in April 2025. Junie is JetBrains' first-party coding agent, meaning JetBrains' own product, and it is powered by Claude. After that launch, JetBrains observed strong developer demand for an open AI ecosystem, one in which developers are free to work with various agents. That demand was part of the path toward Claude Agent, which JetBrains integrated as its first third-party agent. In Amara's timeline, Junie's April 2025 debut comes first, followed by the demand for more choice.